**`--health-host 127.0.0.1`**

`--health-host 127.0.0.1` is a start flag for the Claude Code self-hosted runner orchestrator, the process that runs `spawn-runner` hooks for on-demand runners. It serves the `/healthz` and `/metrics` endpoints on loopback only. Without the flag, the orchestrator serves both on every network interface, and both answer without credentials. The restriction has a limit: a process that shares the orchestrator's loopback interface, such as another container in its pod, can still read them. Self-hosted environments are in public beta on Team and Enterprise plans.